**Starting a cloud session without choosing a repository**

A Claude Code user who wants a cloud session but has no repository to select can still start one, provided the session's environment is Anthropic-hosted. Skipping the repository choice became possible with the release of November 4, 2026, version 2.1.318. The choice that allows it is named No repository.